**Our app already loads its settings its own way. Is an environment variable the only route for giving the Anthropic Java client an API key?**

It isn't. The Anthropic Java SDK lets you set the key directly through the client builder instead of reading it from system properties or environment variables:

```java
import com.anthropic.client.AnthropicClient;
import com.anthropic.client.okhttp.AnthropicOkHttpClient;

AnthropicClient client = AnthropicOkHttpClient.builder()
    .apiKey("my-anthropic-api-key")
    .build();
```

Start with `AnthropicOkHttpClient.builder()`, pass your key to `apiKey()` in place of the placeholder string, and call `build()` to get an `AnthropicClient`. Create this client once and reuse it across the application, since each client has a connection pool and thread pools that are more efficient when shared between requests.